**New to prompting Claude. If I want it to copy a sample format, what order do the pieces of the prompt go in?**

A workable pattern has four parts. Begin with Claude's role and task, then supply the input data inside tags, then introduce the sample structure, and finish by naming the items to process in that format. Here `{{DATA}}` marks where your own data goes, and the sample is shortened:

```text
As a Market Intelligence AI, your task is to analyze data about our competitors. Here is our competitor data:
<data>
{{DATA}}
</data>

Output following this example format:

<competitor>
  <name>Rival Inc</name>
  <overview>A 50-word summary.</overview>
</competitor>

Now, analyze AcmeGiant and AcmeDataCo using this format.
```

The final line ties the requested companies back to the sample through the words "using this format."